The ClickUp plugin is a listing in the Claude marketplace on claude.com. According to its description, it lets a user search, create and retrieve ClickUp tasks and documents, add comments, and track time. All of these actions are requested through natural language commands, meaning instructions written in ordinary wording. The listing page offers an "Add to Claude" link.